`bundle_limit_exceeded` is an HTTP 400 error code from the beta Claude Tag Create Bundle endpoint, `POST /v1/organizations/claude_tag/bundles`. It means that the organization has reached the limit on Bundles, the named sets of access that Claude can use in a Slack channel or workspace. The request returns 400 if the organization already has 400 or more Bundles. The code appears in `error.details.error_code` in the response body.